**In-app Workforce Identity sign-in: the token flow in Claude Desktop on 3P**

In-app Workforce Identity sign-in lets users of Claude Desktop on 3P reach Google Cloud's Agent Platform (formerly Vertex AI) with their corporate identity. The app opens the system browser and runs an authorization-code flow with PKCE against the organization's identity provider (IdP). It takes the ID token that the IdP returns and exchanges it at `sts.googleapis.com` for a Google Cloud access token. The IdP's refresh token is kept on the device, encrypted with the operating system's secure storage.